**Where the read runs decides how you get the token**

An analyst opening a flagged message at their desk and a backend process fetching messages unattended authenticate differently on Claude Platform. The analyst signs in from the CLI, which switches every client on that machine to the new profile:

```bash
ant auth login --profile flagged-messages --scope flagged_messages:read
```

The backend process relies on a Workload Identity Federation rule that carries the same scope, matches exactly one workload identity, and uses a service account holding the admin role. Either route requires a Claude Console organization admin and yields the `flagged_messages:read` token for the beta Safety Cases API.